A company on the Scale usage tier may want its Claude API bill to stay far below the $200,000 USD that the tier permits each calendar month. It can pick a lower amount for itself, though never one above the tier's cap. The steps take place in the Claude Console: go to `platform.claude.com/spending/spend-limits`, find the organization's **Monthly spend limit**, click **Set limit** or **Adjust limit**, and type the new figure. The result is a self-set spend limit used to control costs.